A data engineer on Linux writes a launch script for Claude Code with `--tools "default"`, then notices that `Glob` and `Grep` aren't among the session's tools. The task-tracking tools he expected are missing too, and he wonders whether his install is broken.

The install is fine. The `--tools` flag of the Claude Code CLI restricts Claude's built-in tools in a session running on the machine where it starts, and `"default"` selects the default set. On macOS, Linux, and WSL, that default set omits `Glob` and `Grep`.

Task-tracking tools are opt-in, and the way to opt in is to name them in `--tools`. A named list is comma-separated, in this form:

```bash
claude --tools "Bash,Edit,Read"
```

He adds the names of the task-tracking tools he wants to that list. MCP tools are unaffected by the flag either way.